Getting an answer without up-front thinking takes very little JSON in the Claude API: a `thinking` object that names a type and stops there. No budget, display option or block binding goes with it, since `budget_tokens`, `display` and `block_binding` are all rejected with a 400 error in this mode. Which type to name depends on the model. For Claude Haiku 5.5 or Claude Opus 5 it is `{"type": "disabled"}`. For Claude Sonnet 5.5 it is `{"type": "between_tools"}`. On all three models, effort must be `high` or lower.